**I thought any new redirect URI sends a live app back to review. We want to add one on `login.example.com`, and our homepage is on `example.com`. Is that going to happen?**

Not if `example.com` is proven. On a live Sign in with Claude OAuth app (beta), a new redirect URI starts no review when it falls under the same proven domain as the homepage or as a redirect URI that's already registered. A proven domain is one verified with a DNS TXT record in the Claude Console, and it covers its subdomains, so `login.example.com` qualifies. The requirement you do have to meet is that both the new URI and the homepage are on a proven domain.